**The `block_id` parent in the Notion API**

`block_id` is the Notion API parent type used when a block is nested under another block. Blocks are the pieces of content in Notion, such as paragraphs, list items and toggles, and a block can have children of its own. The notion-api skill in Anthropic's claude-tag-plugins repository shows the parent object of such a child block like this:

```json
{"type": "block_id", "block_id": "..."}
```